Starting a chat with Claude by typing does not lock that chat into text. The same conversation can continue in speech and later return to the keyboard, with the previous context kept each time, so there is no need to open a new chat. This back-and-forth between typing and talking is part of Claude's voice mode, which is in beta for all plans on Claude Mobile, Claude Desktop, and the web.